**Reading, checking and changing Kotlin code in Claude Code**

For reading Kotlin code, one Claude Code plugin offers semantic highlighting, documentation hovers and navigation to both Kotlin and Java sources. For writing and checking it, the same plugin supplies code completion and on-the-fly diagnostics. For changing it, there are code actions with quickfixes and inspections, import organization and rename refactoring. All eight are key features listed for Kotlin LSP in the Claude plugin marketplace.